**Noticing who could use more help with Claude Code**

Some members of a team might benefit from additional support with Claude Code. To spot them, an organization on a Team or Enterprise plan, or one using the Claude Console, can monitor usage person by person. Each member's email address appears with a total of accepted code lines for the current month, and the list can be searched or exported as a CSV. Claude Code usage analytics calls this user-level metric Individual usage. Individual Pro, Max and Ultra plans have no access to these analytics at this time.